A front-end developer for a shoe brand serves customers on a website and over a plain messaging channel, and he needs to know how each shows products and where buying finishes. `/scaffold-commerce-agent`, in the commerce-builder Claude Code plugin from anthropics/commerce-agents, records a renderer mode for every surface, whether a UI, a text-only channel, a console, or headless. The mode is `components` when the surface renders `ui` events and `text` when the shell formats each payload as text.

For a shopping agent, the interview also asks what completes the purchase after the `checkout` card: the app's own checkout route, the platform's hosted checkout URL (`docs/backends.md` says when), or one handoff per seller on a marketplace. The URL comes from `StorefrontBackend.checkout_handoff` or from the host at render time. Skipping the question gives one UI in `components` mode, no existing cards, and the handoff recorded as a TODO.